An app that must both show a user's video and process its frames need not pick only one Zoom Video SDK rendering path on Windows, because both can run at the same time. One subscription lets the SDK draw through the Canvas API, and a second sends frames through the Raw Data Pipe to a processing delegate:

```cpp
user->GetVideoCanvas()->subscribeWithView(displayHwnd, aspect, resolution);
user->GetVideoPipe()->subscribe(ZoomVideoSDKResolution_360P, processingDelegate);
```

To cut CPU load, the processing subscription should ask for a lower resolution, and here it requests `ZoomVideoSDKResolution_360P` (640x360). The partner-built Zoom plugin in Anthropic's knowledge-work-plugins repository calls this the hybrid approach.